**Our outputs passed review and I don't want them to change. What can I still do to cut Claude API spend, and are there catches?**

Four levers lower the bill without lowering output quality: prompt caching, token hygiene (trimming tokens you don't need), batch processing, and auditing your prompt against the model you currently run.

Two of them carry a caveat. Batch processing is 50% off, but you pay in latency, so it fits work that can wait up to 24 hours. Context editing counts as token hygiene, yet in Anthropic's internal measurements it cost more than it saved on a short run and made no difference on a long one. Measure it on your own workload before counting it as a saving.